A 400 error that appears after switching Messages API code to Claude Sonnet 5.6 can come from five habits carried over from older code: disabling thinking or giving it a budget, editing content that precedes thinking blocks being sent back, forcing a tool call with `any` or `tool`, sending `temperature`, `top_p`, or `top_k`, and finishing `messages` with a prefilled assistant turn. Each habit violates one of the Claude Sonnet 5.6 request requirements, which call for omitted or adaptive thinking, unchanged earlier turns, `auto` or `none` tool choice, no sampling parameters, and no prefill.